**Q: I run identity for our company, and our developers reach Claude Code through Vertex AI. I hear there's a new sign-in that doesn't need gcloud. What do I have to prepare?**

Claude Code 2.1.345 added two sign-in methods to the `/login` command: Workforce Identity for Vertex AI and Microsoft Entra ID for Foundry. They are for organizations managed in Anthropic's Enterprise Admin Console, and this sign-in replaces gcloud or az.

Workforce Identity admins have one job to finish first. Before people update, register the redirect address that ends in `/gateway-sign-in/callback` with your identity provider. The order matters: if people update while that address is unregistered, they can't sign in.